Where does Zoom send a tutor back after she approves access? Hannah, who builds scheduling software for a tutoring agency, has to answer that question, because her app will act for each tutor's own Zoom account.

In the Zoom plugin from the partner-built directory of Anthropic's knowledge-work-plugins repository, the OAuth environment variables reference names the key for this: `ZOOM_REDIRECT_URI`. It is required for user-level OAuth, and it serves as the authorization code callback, meaning the address that receives the authorization code. The reference places its value in Zoom Marketplace, under the OAuth redirect/allow list.

Hannah looks up the address in that redirect/allow list and sets it in her `.env` file, next to the two required keys:

```
ZOOM_CLIENT_ID=
ZOOM_CLIENT_SECRET=
ZOOM_REDIRECT_URI=
```